**Q: Our admin panel for Claude Managed Agents schedules has a "Disable" toggle, and I wired it to the archive endpoint. Archiving is the gentle option, right?**

No, rewire it before someone clicks it. For a scheduled deployment (an agent running on a cron schedule, in the Managed Agents beta), archiving is terminal: the schedule stops and the deployment becomes immutable. A toggle implies that people can switch it back, and the reversible operation is pause.

```
POST /v1/deployments/{deployment_id}/pause     reversible
POST /v1/deployments/{deployment_id}/archive   terminal
```

Pause suppresses the scheduled triggers until you call `/unpause` on the same deployment. Keep archive for a separate "retire permanently" button. The Python and TypeScript SDK methods are `client.beta.deployments.pause` and `client.beta.deployments.archive`.